**What does each value of `mcpScheduledTaskApprovalLifetimeDays` do, including bad input?**

Experienced admin here, Claude Desktop on 3P. I also set `mcpPersistentAlwaysAllowEnabled` and want to know how they interact.

**Answer:** The key (Claude Desktop 2.7032.0 or later) controls standing approvals of MCP tools on scheduled tasks.

* **Unset, the default:** approvals never expire, but the prompt offers the option, and stored approvals are used, only while `mcpPersistentAlwaysAllowEnabled` is `true`. An empty value counts as unset.
* **`1` to `3650`:** each approval lasts that many days, and the option is offered even while `mcpPersistentAlwaysAllowEnabled` is `false`.
* **`0`:** the prompt doesn't offer the option, and stored approvals aren't used.

Any value that isn't a whole number from `0` to `3650`, such as `4000`, is treated as `0`, so an oversized number removes the option.